What can an administrator conclude once a Claude Enterprise member's sign-out reports success? The sign-out itself is done. Whether the person's push-notification registrations are already removed, and whether the list of browsers that skipped two-step verification has been cleared, remains unconfirmed, even though the request performs both. This is the meaning of a 200 response to the Admin API's sign-out request, which is in beta and is sent as `POST /v1/organizations/users/{user_id}/sign_out` with the header `anthropic-beta: admin-user-sign-out-2026-10-08`.